`anthropic-version: 2026-10-21` is the complete version header for a raw HTTP request to the Claude API. The header is required, and its job is to say which API version the request uses. The same value appears on basic, streaming, tool use and extended thinking calls to the Messages endpoint. It identifies neither the model, which is set by `model` in the JSON body, nor a beta feature, whose ID goes in `anthropic-beta`.

```bash
-H "anthropic-version: 2026-10-21"
```